Silencing Claude in one Slack channel doesn't call for removing that channel from Claude Tag (beta, Claude Enterprise organizations only). Removal hands the on-or-off decision to inheritance, which means Claude may end up on in the channel again, and it also deletes the channel's settings, sessions, and memory for good. When off is all you want, leave the channel's Terraform resource, `anthropic_beta_claude_tag_slack_channel`, in your configuration and write `enabled = false` inside its `settings`.